When a session attaches a memory store on Amazon Bedrock, the agent is shown the label that the store was given. That label runs from 1 to 255 characters, excludes control characters, and may repeat one already used by another store. In the Anthropic Terraform provider it is set through the string argument `name`, for example `name = "User Preferences"`, and nothing else on the `anthropic_beta_bedrock_memory_store` resource is mandatory.